**Q: If someone archives my agent by accident, I assume my scheduled Managed Agents deployment keeps erroring every morning until I notice?**

No. As the Sentry triage quickstart in anthropics/claude-quickstarts describes it, permanent failures pause the deployment automatically and set `paused_reason`. The errors it names are `vault_not_found_error`, `agent_archived_error`, and `environment_archived_error`. The pause keeps a misconfigured deployment from failing on schedule indefinitely. Transient failures, such as rate limits or backend errors, leave the deployment unpaused.

Either kind of failure leaves a trace. Every trigger writes a deployment run record, which carries `error.type` when no session was produced, and the quickstart's `runs.py` lists both kinds:

```bash
uv run python runs.py
```